The marker `[LIMITED DATA — N documents reviewed]` appears on any section of an employment-legal practice profile (the plugin's saved configuration) that was built from fewer than 10 documents. It comes into play when a team has scattered folders or no system and can only hand over what it manages to pull. Teams with an HRIS or good visibility are asked for 10-20 items across termination memos, offer letters, severance agreements, PIPs and accommodation requests, ten being a good floor and twenty much clearer. These thresholds come from the `cold-start-interview` skill in Anthropic's claude-for-legal repository.